`GetBatchInference`, an IAM action in the `aws-external-anthropic` namespace of Claude Platform on AWS, covers two routes. One is `GET /v1/messages/batches/{id}`, which reads a message batch's metadata, and the other is `GET /v1/messages/batches/{id}/results`, which downloads its results. Any principal given this action to read a batch can therefore fetch the batch's output as well. The `Get*` wildcards in the managed policies `AnthropicReadOnlyAccess`, `AnthropicInferenceAccess` and `AnthropicLimitedAccess` include it.